A web page that Claude edits in a Cowork project usually refreshes on its own once opened from **Files** or Claude's message, given Claude Desktop with the organization's own model provider and the project coordinator on. Clicking inside the page pauses that, because it might hold typed input, and the file may read **Out of date**. When Claude finishes or waits for a reply, clicking or typing in the message box brings up the update, unless something was typed in the page, which keeps the old version. To see the new version anyway, choose **Reload** at any time, accepting that work done in the page is lost.